An Owner at a publishing house ran the organization-wide move from claude.ai/design, and a handful of colleagues' projects are still stuck on problem files. The December 14, 2026 closing date is getting near.

After "Move everything" from standalone Claude Design, an Owner or the Primary Owner can move everyone's projects without those files. This is the option to use last. It leaves the files out for good, including in private projects, and the projects' owners aren't asked and get no message. She should tell them first, since they may want to fix their files. Then:

1. After people fix their files, click "Move what's left" in the banner or in the Claude Design menu on Claude's Artifacts page, and let it finish.
2. In the results, open "Can't move in full yet."
3. Click "Move without those files."